The final entry of `usage.iterations`, the per-sampling-step usage array in Claude Messages API responses, reflects the effective context size after compaction. This applies to threshold compaction, the beta (`compact-2026-01-12`) that swaps older context for a summary at a token trigger. If a `compaction` iteration with 180,000 input tokens is followed by a `message` iteration with 23,000 input and 1,000 output tokens, the latter counts describe the shortened context.